Allow network egress, when toggled off by a Claude Team or Enterprise owner, limits Claude's code execution and file creation to pre-installed packages. Code in the sandbox, the isolated container where Claude's code runs, then has no internet access. Claude can still build Excel models, create presentations and analyze data in this mode. The setting does not block every route out, because connectors and artifacts can still send data.